**What happens if admins do nothing**

Doing nothing doesn't keep Chat and Cowork separate in a Claude Enterprise organization. The general availability email sent to the organization names a date, and on that date the unified Claude experience (Chat and Cowork merged into one) switches on by default. An admin who isn't ready for the change can hold it off for now by opening Organization settings > Capabilities and selecting Keep disabled.